**`description` in Update Environment**

`description` is an optional body parameter of the Claude API's beta Update Environment method, `POST /v1/environments/{environment_id}`. It holds the updated description of the environment and has a maximum length of 1024. Leaving the parameter out preserves the current description. Sending null clears the description to null. An empty string is treated differently from null and is stored as an empty string.